**Python SDK: what's the minimal code to see Claude's token spend before adding a task budget?**

Make an ordinary Messages API call with no `task_budget` and read the usage field:

```python
client = anthropic.Anthropic()

response = client.messages.create(
    model="claude-opus-5-6",
    max_tokens=4096,
    messages=[
        {"role": "user", "content": "Find the flaky tests and suggest fixes."}
    ],
)

print(response.usage.output_tokens)
```

The `response.usage.output_tokens` value covers text, thinking and tool calls for that one request to Claude Opus 5.6. An agentic loop makes several requests, so sum the value across all of them. To get the full per-task figure, also add the tokens of the tool results you append between requests. That total is the baseline for sizing a task budget, the beta advisory token allowance for a whole loop (header `task-budgets-2026-03-13`).